`GET /rest/api/3/project/{keyOrId}/versions` and `GET /rest/api/3/project/{keyOrId}/version` are two separate Jira Cloud REST API endpoints whose paths differ by one letter. The plural form returns every version of the project with no paging and is meant for small lists. The singular form returns a paged version list. This distinction is recorded in the API reference of the jira-api skill in Anthropic's claude-tag-plugins repository.

```
GET /rest/api/3/project/{keyOrId}/versions   # all versions, unpaged
GET /rest/api/3/project/{keyOrId}/version    # paged
```